"Request not authenticated" is a 404 error case in the Claude Compliance API. It applies to a request that carries no key, or that carries a key of a type other than a Compliance Access Key (`sk-ant-api01-...`) or an Admin API key (`sk-ant-admin01-...`). Such a request gets a 404 where a developer might expect a 401. This holds on every endpoint except two: organization settings and Security posture. A flagged message read that sends an access token is a separate case and needs no key.